The staff of a crossword publisher want Claude to start fixing bugs in their grid generator, which it has so far only been able to look at. Their developer adds that repository to the editable list and receives status `400`:

```text
repositories: an entry would raise read-only access that the bundle grants; send `read_only_repositories` too; `details.repositories` lists each one
```

This is `repository_read_only` in the Claude Tag API (beta, for Claude Enterprise organizations). The request contained only `repositories`, the Bundle's write access list, and an added entry covers a repository that is read-only in that Bundle. Because the publisher does want edits, the developer resends with both `repositories` and `read_only_repositories`. Had the upgrade been accidental, the fix would be to drop the entries in `error.details.repositories`, which leaves those repositories read-only.